When you want Claude out of a website it signed in to, there are two ways to close the session: tell Claude to sign out, or take over the browser and do it by hand. Getting rid of the conversation does less than you might expect. The saved login survives, Claude Duet's browser and Claude for Mac's built-in browser aren't cleared, and the only thing chat deletion clears is that chat's own cloud browser. Claude's saved logins are in beta and rolling out gradually in the US to Pro, Max, and Ultra plans.